**I know what I want Claude to do, but I'm bad at wording prompts. Does Anthropic offer something that helps with a first draft?**

Anthropic released a prompt generator tool for this purpose. It was added on May 10, 2024 to the Developer Console, the web interface for the Claude API. The prompt generator helps you guide Claude to produce high-quality prompts tailored to your specific task, so Claude does the drafting while you supply the direction. Note that it generates prompts, which is a different job from the Console feature added on July 9, 2024 that uses Claude to generate test cases for a prompt.